**Q: If I publish an artifact from Claude Code, it stays private to me unless something changes, right?**

Yes. Every Claude Code artifact is private to its author by default. An artifact is the live, interactive web page that Claude Code builds from a session's full context, and Anthropic describes these pages as shareable, but the starting state for each one is that it belongs privately to the person who made it. Access is also governed at the organization level: admins manage it with an organization toggle and role-based scoping. Anthropic stated the private default when it announced the beta on June 18, 2026.